**Shift handoff: the research session still running on Managed Agents**

Marco, the competitor-research job is a single Claude Managed Agents session, and it has been working since morning. These are the things that puzzled me today.

**The history is very long.** Leave it alone. Sessions have built-in context compaction: as the conversation approaches the maximum context, the API condenses the history automatically so the interaction can continue. Prompt caching is built in as well. Repeated historical tokens get cached, which cuts processing time and cost.

**The `agent.thinking` events look empty.** Nothing is broken. Extended thinking is on by default in sessions, and those events only signal that thinking is in progress. They carry none of the thinking content, so there is no reasoning text to extract from them.

**Priya asked how much web activity the job has generated.** Fetch the session and open `usage`, the object of cumulative totals. Beside the token counts is `server_tool_use`, which gives the request counts for web search and web fetch.

**Two durations disagree.** When I checked, `stats.active_seconds` was higher than `usage.active_seconds`. The session runs threads concurrently, and the two fields treat that differently. The `stats` value adds each thread's time, so two threads busy during the same minute contribute 120 seconds. The `usage` value counts any moment when at least one thread was running, and overlap counts once, so that minute contributes 60. If Priya wants to know how long the session was busy, give her the `usage` number.